Every chat request from a museum audio-guide app is refused after a permissions cleanup. The developer removed the role's other policies and kept only the one that forbids uploads and bulk jobs on the app's workspace in Claude Platform on AWS, assuming everything unmentioned would still work.

That remaining document is the feature-lockdown policy for workspaces that handle Zero Data Retention (ZDR) data: a Deny on `aws-external-anthropic:CreateBatchInference` and `aws-external-anthropic:CreateFile`. A Deny-only IAM policy grants no permissions on its own, so nothing authorizes `POST /v1/messages`.

The fix is to attach an Allow policy alongside it. One option is the managed `AnthropicInferenceAccess` policy, whose `Get*` and `List*` wildcards also give read access to content in every workspace. The other is a single-workspace policy allowing `CreateInference`, `CountTokens`, `GetModel`, `ListModels` and `GetWorkspace` on the workspace ARN. With API key authentication, that custom policy also needs `CallWithBearerToken` on `Resource: "*"`.